A Kubernetes projected service-account token is one of four common places where a workload finds the JWT that Workload Identity Federation requires for the Claude API. The others are the GitHub Actions OIDC endpoint, the Azure Instance Metadata Service (IMDS) and the Google Cloud metadata server. On most platforms the token is already available through a channel like these. Within the JWT, the `iss` claim identifies the identity provider, and `sub` together with other claims identifies the specific workload.